**Effort levels aren't equivalent across models**

An effort level, the value of `output_config.effort`, might not yield the same amount of thinking on Claude Sonnet 5.6 as it does on other models. For that reason, run several levels against your own tasks and compare both quality and cost. If the level has to change while a conversation is in progress, per-message effort does that. Per-message effort is a beta feature and is available on supported platforms.